**I'm fairly new to Claude Code hooks. Sometimes I add another folder halfway through a session, and I'd love for something to react when that happens. Does any hook cover it?**

The `DirectoryAdded` hook does, and it arrived in Claude Code 2.1.219. It fires after a new working directory has been registered in the middle of a session. Two things can trigger it: the `/add-dir` slash command, and the `register_repo_root` control request sent through the SDK. Note the timing, since the hook runs after the directory is registered rather than before.